Some requests from a community radio station's playlist tool fail right after a server pod starts. The station's load balancer holds a list of pod addresses and spreads traffic over all of them, whatever state they are in.

In a self-hosted Claude Managed Agents install on Kubernetes, traffic may go only to servers that are ready. The `cma-server` chart runs two servers behind the `cma-server` Service, and that Service already skips servers that aren't ready. The station bypassed it, which leaves two ways forward.

One is to point the load balancer at the `cma-server` Service, which then does the filtering. The other is to keep reaching the pods directly and configure a probe on each pod for this path:

```
/cma-server/readyz
```

A pod that answers the probe with `503` must be skipped by the load balancer.